The Box connector for Claude operates within the access rules that an organization already has in Box: existing Box permissions and governance controls apply when Claude uses it. Administrators manage which of the tools are available. One capability carries an explicit condition, which is that binary file uploads and downloads require an administrator to enable the relevant Box MCP Server tools.